Two panelists talk over each other during a community radio video stream, and the volunteer who built the caption box sees their half-finished sentences overwrite one another. A translated line makes it worse.

The React `LiveTranscription` example in the Zoom plugin (anthropics/knowledge-work-plugins), written for the Zoom Video SDK for Web, avoids this by storing two kinds of captions separately. Final captions go into a `transcriptions` state array. Interim captions, meaning those still being updated, go into a `Map`:

```typescript
const [transcriptions, setTranscriptions] = useState<TranscriptionEntry[]>([]);
const [interimMap] = useState(new Map<string, TranscriptionEntry>());

const key = `${userId}-${source}`;
```

The key joins the speaker's `userId` with `source`, which is `'caption'` or `'translation'`. Each speaker and source pair therefore holds exactly one interim entry. Two speakers never share a slot, and one speaker's caption and translation stay apart.